Twelve core plugins ship with Anthropic's claude-for-legal repository, and their skills are first-party rather than community skills. None of those skills may be removed with the Legal Builder Hub's uninstall command. When a requested skill name turns out to point to a path within one of the 12 core plugins, Claude is told to refuse. This protection is the second safety rule in the hub's `uninstall` skill.